**A merge to avoid when building conversation history**

Joining everything a paused Claude response returned into one `assistant` message is a mistake if it includes the half-finished block. Under the Resumable Messages beta, that partial block is reported for information only and doesn't belong in `messages`. In Python, on the parsed JSON response:

```python
blocks = response["content"]  # complete blocks
# Wrong: blocks += response["incomplete_content"]
```

Resuming code may skip the partial block without reading it. The field that carries it, and whose items never go back to the API in `messages`, is `incomplete_content`.